**Worked Example: Preparing a Campaign Page with the Adobe Experience Manager Plugin**

Suppose an author is building a campaign page in Adobe Experience Manager (AEM) and has added the Adobe Experience Manager plugin from the Claude marketplace. The requests below are illustrations, and each one matches a capability that the plugin's marketplace listing claims.

1. The author writes, "Find assets for the campaign page I am authoring." The listing says that the plugin searches for assets and that users can ask in plain language for assets suited to the experience being authored.

2. After choosing an image, the author asks for it to be resized, and then for a rendition for a social channel. Generating renditions of assets is a listed capability. The listing also names resizing or converting an image, finding and applying Smart Crop, and creating channel-specific renditions for social and marketing channels.

3. Next comes a request to update the campaign page and edit a content fragment. According to the listing, pages and content fragments can be created, edited, searched and published by describing the need, without navigating the AEM user interface.

4. To finish, the author either asks for the page to be published or asks for the content to be scheduled. Scheduling content and updating a page or campaign are both among the plain-language tasks in the listing.

The author phrases all four steps as descriptions of the desired result. The plugin itself provides five tools, named in the listing as `list-aem-environments`, `lookup-api-spec`, `read-api`, `write-api` and `delete-api`.